# Walkthrough: One Addition from Idea to Edit in `/revise-claude-md`

This walkthrough follows a single lesson through `/revise-claude-md`, the slash command in the claude-md-management plugin of Anthropic's claude-plugins-official repository. The command updates CLAUDE.md, the memory file that gives Claude Code context about a project, and it moves through five steps in order.

**Steps 1 and 2: reflect, then find.** Claude considers what context it lacked during the session and identifies a lesson. It then finds the project's CLAUDE.md files.

**Step 3: draft.** The lesson is compressed to a single line, since the command allows one line per concept. Length matters because CLAUDE.md becomes part of the prompt. The line pairs a command or pattern with a short description:

`<command or pattern>` - `<brief description>`

**Step 4: show.** At this point nothing has been written. Claude displays the proposal using the command's template:

````
### Update: ./CLAUDE.md

**Why:** [one-line reason]

```diff
+ [the addition - keep it brief]
```
````

The heading names the target file, the **Why:** line gives the reason in one line, and the `diff` block marks the new text with a leading `+`. Every addition gets this presentation.

**Step 5: apply with approval.** Claude asks whether the user wants the changes made. Suppose additions were proposed for two files and the user accepts only those for `./CLAUDE.md`. The command's instruction is to edit only approved files, so Claude changes that one file and leaves the other untouched.